**HTTP and SSE transports for MCP in the Claude Agent SDK**

HTTP and SSE are the Claude Agent SDK's transports for MCP (Model Context Protocol) servers that are hosted in the cloud and for remote APIs. A configuration for either one contains the server's `url` and a `type`. Set `type: "sse"` when the server uses SSE, and `type: "http"` when it uses the streamable HTTP transport. This TypeScript entry connects over streamable HTTP:

```typescript
mcpServers: {
  "claude-code-docs": {
    type: "http",
    url: "https://code.claude.com/docs/mcp"
  }
}
```